Claude Opus 5.6 offers a balance of cost, accuracy and response time for customer support chat, which is why Anthropic advises starting with it. Model choice for a support agent depends on the trade-offs among those three factors. Claude Opus 5.6 also suits the most complex support scenarios, the ones that require deep reasoning across long, multistep conversations.